Priya is adding up the passed and failed checks in a test run of her Claude Code plugin, and her arithmetic doesn't match the score on the page. One check seems to have had no effect at all.

She is probably counting a grader that isn't scored. In `claude plugin eval` (Claude Code v2.1.269 or later), a grader is a pass/fail check on what Claude produced, and some graders don't count toward the score. `tool_used: Skill` is one example.

The HTML report, `report.html`, marks these graders. When Priya looks inside a case at the graders listed under a run, each one that doesn't count toward the score carries a `plugin-fired indicator` badge. She should leave the badged graders out when she reconciles a run's pass and fail chips with its score.